**An edit that errors live but not overnight**

During the day, a pipeline sends Claude Opus 5.6 a conversation with a trimmed early message plus its old thinking, and receives a 400 error because the thinking no longer matches what preceded it. At night, the identical conversation is submitted in bulk and returns no error. The prefix check failed there too, and the failing thinking blocks may have been dropped. Neither request set the beta `prefix_mismatch_behavior` option. The nighttime result is the exception made for items in the Message Batches API.